**Meeting transcripts, Teams content, and SharePoint pages on personal accounts**

A meeting transcript, a SharePoint site or page, and Teams content are all unreadable for the same reason when a person has linked a personal Microsoft account to Claude. In Claude's Microsoft 365 connector, the `read_resource` tool can't read those content types for a personal login. The restriction covers accounts like Hotmail, MSN, Live, and Outlook.com, which people connect on the Free, Pro, Max, and Ultra plans.